# Decision Guide: Direct Resource or Resource Template in an MCP Server

When a Model Context Protocol (MCP) server exposes data as resources, it can make that data discoverable in two ways. Either way, each resource is identified by a unique URI and can declare a MIME type so its content gets appropriate handling.

## Choose a direct resource for one specific piece of data

A direct resource is a fixed URI. `calendar://events/2027-06` returns calendar availability for June 2027, and `file:///path/to/document.md` identifies a single document.

## Choose a resource template for flexible queries

A resource template is a parameterized URI with placeholders in braces. `travel://activities/{city}/{category}` returns activities by city and category. Filled in as `travel://activities/Barcelona/museums`, it returns all museums in Barcelona.

## How clients find each kind

| Pattern | URI style | Discovery method | What the method returns |
| - | - | - | - |
| Direct resource | Fixed | `resources/list` | Array of resource descriptors |
| Resource template | Parameterized | `resources/templates/list` | Array of resource template definitions |

The two patterns have separate discovery methods, so a client that wants both kinds calls both.

## Describing a template

A template can carry metadata, including a title, a description and the expected MIME type. This metadata makes the template discoverable and self-documenting. A travel server might define flight search this way:

```json
{
  "uriTemplate": "travel://flights/{origin}/{destination}",
  "name": "flight-search",
  "title": "Flight Search",
  "description": "Search available flights between two airports",
  "mimeType": "application/json"
}
```

With this one definition, users can search routes between any two airports. A traveler's saved European preferences, on the other hand, are one specific data set and suit a fixed URI such as `travel://preferences/europe`.